**Q: `gsutil` gives 401 every time Claude Tag runs it. Fix?**

Have Claude use `gcloud storage` instead. In Claude Tag's federated agent access, `gsutil` requests fail with a `401` error on the hosts in a Google Cloud connection's **Allowed hosts**. This is one of the tool limits that come from Agent Proxy changing the requests a cloud connection covers (current behavior, may change). `gcloud storage` has an exception of its own: if the connection has **Path prefixes** for the Cloud Storage host, it can't read objects in folders. For those objects, list the bucket's XML API path, such as `/example-reports/`, and have Claude use the XML API.